A website builder has Claude hand a full page of HTML to a "save page" tool. A watchdog timer cancels the stream after a few silent seconds, and it fires mostly on long pages.

The silence can be normal when a Messages API stream involves tools. By default, the Claude API buffers each key and value in the tool's `input` until it is complete, so there might be a delay between events while the model generates a value. Once a key and value are finished, the API emits them as multiple `content_block_delta` events containing chunked partial JSON. A long HTML value can therefore look like a gap followed by a burst.

The watchdog should allow for these gaps. Tool use also supports fine-grained streaming for parameter values, which is enabled on individual tools with `eager_input_streaming`.